**Finding the broken pair among custom headers**

A description such as `distinct header 2 of 3 parsed from ANTHROPIC_CUSTOM_HEADERS` tells you by number which custom `Name: Value` pair Claude Code rejected, while leaving out the header's name and value. The pair has a character, in its name or its value, that HTTP headers can't carry. Rewrite that pair, and make sure every pair in the variable sits on its own line. The message carrying this description starts with `Invalid ANTHROPIC_CUSTOM_HEADERS · Fix the environment variable`.